Which requests are affected by the data handling status of Claude Managed Agents (beta)? That status rules out HIPAA eligibility entirely, and it rules out zero data retention (ZDR) unless Managed Agents is self-hosted under Legacy ZDR. It applies to the endpoints for agents, sessions and environments:

```
/v1/agents
/v1/sessions
/v1/environments
```